Three days went into hunting for a bug in a moving company's quote assistant. The prompt is byte-for-byte identical between requests, yet it gets reused less often than traffic suggests it should. The website, the mobile app and the phone-agent console each call Claude from a different workspace.

That split is the thing to check before blaming the prompt. Prompt caching stores a prefix marked with `cache_control`, and on the Claude API, Claude Platform on AWS and Microsoft Foundry those caches are isolated per workspace. The same prompt sent from three workspaces writes three entries, and each channel reads only its own, so every entry sees just a share of the traffic.

Sending all three channels through one workspace lets them share an entry. On Amazon Bedrock and Google Cloud the isolation is per organization instead, and no platform shares caches across organizations.